A 2-page Problem Ideation Document, 10-15 key papers and an early judgment of novelty and feasibility are what a researcher should hold after roughly a week of idea generation. Getting there means using Skill 1's intuition pumps, steering clear of common ideation traps, producing 2-3 candidate projects, checking scope against a preliminary literature search and picking the most promising candidate. This step is Phase 2 (Ideation) of the Skill 9 complete workflow in the scientific-problem-selection skill of Anthropic's Bio-Research plugin.